**Briefing: before exposing the Linear × Claude Managed Agents bridge**

*Subject.* The quickstart in `managed-agents/linear` of the anthropics/claude-quickstarts repository lets Linear users get a comment back from a Claude Managed Agent, an agent that Anthropic runs, by `@mention`ing it in an issue or assigning the issue to it. The bridge is the server that carries these requests to Anthropic and the replies back to Linear.

*Exposure.* Two conditions matter to whoever operates the bridge. The `/oauth/authorize` route has no login in front of it. And each mention from a Linear workspace that has installed the app runs a session on the operator's Anthropic credentials.

*Default protection.* Because of those two conditions, ownership goes to the first Linear workspace that installs. An install from any other workspace is refused and revoked.

*Explicit control.* The variable `LINEAR_ALLOWED_ORG_IDS`, set in `.env`, serves two purposes: it pins the choice of workspace, and it lets the bridge serve more than one workspace. The ID to use is available from the server, which logs the organization ID on install.

*Further reading.* Workspace ownership settles who can install, while the question of what a mention can make the agent do is covered in the project's `skill.md`, in a part titled "Issue text is untrusted input". The README points to it under the heading "Before you expose it". That file also contains the project's mental model, gotchas, setup checklist and debugging notes.